**Research Report Writer: an overview**

Research Report Writer is a plugin listed in the Claude marketplace on claude.com, where its page carries an "Add to Claude" button. Its listing describes a simple exchange. A person asks a question, and the answer comes back as a short report in which the source appears beside each figure.

The listing names the work that Claude does between the question and the report. Material can arrive in two ways: Claude takes links that the user supplies, or it finds sources itself. It then reads the text of the most important PDFs and web pages. The wording is "the most important", so the claim covers a selection of documents and not every document on a topic. Two further steps concern the state of the evidence. Claude shows where the sources disagree, and it lists what it could not read.

Going by that description, a finished report holds three kinds of information about its own basis: the origin of each figure, the points of conflict between sources, and the material that went unread.

Under the heading "What's included", the plugin's page shows two components. The first is a connector named Pagespool for MarkItDown, which connects to api.pagespool.com. The second is named research-report. Both come as parts of the single Research Report Writer plugin.